**What the grant stop steps target**

The stop steps for workload authorization grants (beta) in self-hosted Claude Managed Agents act on an agent and its subagents. A grant is a short-lived JWT identifying the agent, not a user, which the server exchanges for an OAuth access token to a protected MCP server. Finishing the steps ends that agent's access but doesn't lock out the agent's author. The author can still use any other agent that the authorization server allows.